**Q: I'm new to MCP. What does the Java example client actually do once it's running?**

The Java example, `brave-chatbot`, is an interactive chatbot that runs on the command line. It joins Spring AI's support for the Model Context Protocol (MCP) with the Brave Search MCP Server, and it uses MCP protocol version 2025-11-25.

You type questions, and Anthropic's Claude model handles the natural language understanding. The chatbot can answer from its built-in knowledge, and it runs a web search through Brave Search when a question needs information from the internet. It also remembers context from earlier messages in the conversation and can combine information from several sources into one answer.